Mailopoly, a plugin in the Claude marketplace on claude.com, gives an AI assistant a single connection to a user's email accounts. Its listing says that the same connection also covers Slack, Teams, WhatsApp, Instagram, Messenger, TikTok and X messages. That coverage is conditional: according to the listing, it applies when business channels have been added to the user's plan.